**Q: Modal demo logs `REFUSED` and no Sandbox runs. Why, and can I override it?**

Some self-hosted environments do not issue per-session secrets. In the claude-quickstarts Modal demo, a per-session secret is the only credential the Sandbox normally receives, so the webhook force-stops a work item that has none and logs `REFUSED`. You can override this by adding one value to the Modal secret:

```sh
ALLOW_ENVIRONMENT_KEY_IN_SANDBOX=true
```

The item then runs with the environment key inside the Sandbox, and skill downloads are restored as well, since the skills API accepts only that key. Do this only when every session in the environment trusts every other, because the agent can read whatever its Sandbox holds.